**Before and After: Reading the Numbers in Claude Code's Smaller-Install Update**

Anthropic's changelog reports a Claude Code update that changed download size, memory use and startup in the command-line interface (CLI). The table sets the earlier behavior beside the new behavior.

| Area | Before | After | Stated cause |
|---|---|---|---|
| Native install and auto-update download (Linux x64) | About 340 MB | About 75 MB | The native binary is zstd compressed |
| Memory per session | The whole bundle stayed in memory | Roughly 40 to 70 MB less | Code loads on demand |
| Startup | Sandbox and MCP setup held up the first frame | Faster, with no figure given | That setup no longer delays the first frame |

Here zstd is a compression format, the native binary is the Claude Code executable, MCP is the Model Context Protocol, and the first frame is the first screen that the CLI displays.

Two of the rows are measured in megabytes, but they describe different things. The download row gives two totals. Subtracting them shows that a Linux x64 user fetches about 265 MB less on a native install or an auto-update, so the new download is under a quarter of the old size. Anthropic gave these sizes for Linux x64 only.

The memory row gives a saving, not a total. Anthropic says that loading code only when needed, rather than holding the full bundle in memory, frees roughly 40 to 70 MB in each session. That range does not state how much memory a session uses overall.

For startup, Anthropic's claim is qualitative: Claude Code gets to its first frame sooner because it no longer waits on sandbox and MCP setup.